A junior developer is sketching the class that will hear about screen sharing events in a Zoom meeting on Windows. She asks her mentor which notifications a worked example handles, so that she can lay out her own header file.

Her mentor points to `MeetingShareCtrlEventListener` in the Windows Meeting SDK example of the partner-built Zoom plugin, in Anthropic's knowledge-work-plugins repository. It derives from `IMeetingShareCtrlEvent` and overrides six callbacks, covering sharing status, the share lock, content changes, the switch from multi-share to single-share, setting changes and the end of a shared video. In the example, the multi-share handler has an empty body.

```cpp
virtual void onSharingStatus(ZOOMSDK::SharingStatus status, unsigned int userId) override;
virtual void onLockShareStatus(bool bLocked) override;
virtual void onShareContentNotification(ZOOMSDK::ShareInfo* shareInfo) override;
virtual void onMultiShareSwitchToSingleShareNeedConfirm(
    ZOOMSDK::IShareSwitchMultiToSingleConfirmHandler* handler) override;
virtual void onShareSettingTypeChangedNotification(ZOOMSDK::ShareSettingType type) override;
virtual void onSharedVideoEnded() override;
```